**Container registries supported for Docker/OCI images**

Docker/OCI images are one of the package types in the MCP Registry, which is in preview, and six container registries are currently supported as hosts. They are Docker Hub (`docker.io`), GitHub Container Registry (`ghcr.io`), Quay.io (`quay.io`), Google Artifact Registry (any `*.pkg.dev` domain), Azure Container Registry (`*.azurecr.io`) and Microsoft Container Registry (`mcr.microsoft.com`). An image from any of them is listed in `server.json` with `"registryType": "oci"`.